Rafael builds a payments tool for a Model Context Protocol (MCP) server and wants his gateway to see each order's amount in a header. The amount is declared as `"type": "number"`.

The feature for exposing an argument as a header is `x-mcp-header`, an annotation in the tool's `inputSchema` that Streamable HTTP clients mirror into `Mcp-Param-{name}`. Under MCP revision 2026-07-28 it MUST only be applied to parameters of primitive type integer, string or boolean. Parameters of type `number` are not permitted, and Streamable HTTP clients must reject a tool that breaks this rule.

Rafael can redesign the parameter as a whole count of cents:

```json
"amount_cents": {
  "type": "integer",
  "x-mcp-header": "Amount-Cents"
}
```

Integer values MUST be within JavaScript's safe range, −2^53+1 to 2^53−1.